**We redeploy often, and each deploy sends SIGTERM. If the `ant` CLI worker for our self-hosted Managed Agents environment is busy at that moment, does it just drop what it's doing?**

It drains first. `ant beta:worker poll`, the CLI worker that polls Anthropic's work queue and runs tools on your infrastructure, exits cleanly on SIGTERM after draining its in-flight work. SIGINT gets the same treatment.

```sh
ant beta:worker poll --environment-id env_... --workdir /workspace
```

Signal handling is built into this command. With the SDK's `EnvironmentWorker` you wire it up yourself: the TypeScript worker takes an `AbortController` signal that you abort, and in Python you cancel the task running `worker.run()`.